**My Zoom webhook handler rejects unsigned requests. How do I craft a signed test event from the shell?**

The webhook server example in the partner-built Zoom plugin (`anthropics/knowledge-work-plugins`) builds the signature by hand. It takes a timestamp from `date +%s`, forms the message `v0:${TIMESTAMP}:{JSON body}`, hashes it with HMAC-SHA256 through `openssl`, and prefixes `v0=`. It then POSTs the event to `/webhook` with the `x-zm-signature` and `x-zm-request-timestamp` headers.

```bash
TIMESTAMP=$(date +%s)
MESSAGE="v0:${TIMESTAMP}:{\"event\":\"meeting.started\",\"payload\":{\"object\":{\"id\":\"123\",\"topic\":\"Test\"}}}"
SIGNATURE="v0=$(echo -n "$MESSAGE" | openssl dgst -sha256 -hmac "YOUR_SECRET" -binary | xxd -p)"

WEBHOOK_BASE_URL="http://YOUR_DEV_HOST:3000"

curl -X POST "$WEBHOOK_BASE_URL/webhook" \
  -H "Content-Type: application/json" \
  -H "x-zm-signature: $SIGNATURE" \
  -H "x-zm-request-timestamp: $TIMESTAMP" \
  -d '{"event":"meeting.started","payload":{"object":{"id":"123","topic":"Test Meeting"}}}'
```

As written, the signed message has the topic `Test` while the posted body has `Test Meeting`. The example server hashes `JSON.stringify(req.body)`, so make the two match.